**Which M3 code means invoiced, delivered or deleted**

Invoiced has a different number depending on the record type in the Infor M3 ERP: an order line shows `77`, while a purchase order shows `85`. A delivered order line is `66`, and a purchase order that has been put away is `75`. When Claude for Manufacturing skills count anything from M3, deleted records never contribute, and the plugin's ERP connector file identifies those by the code `90`.